While diagramming a fleet-maintenance assistant, a developer wants to show where an unfinished diagnostic call is kept during its ten-minute run. He is also weighing whether to move the chat with Claude Opus 5 onto a message thread.

The answer depends on that choice. Async tools on the Messages API, which answer a slow call with `status: "running"` and deliver the outcome later, are eligible for zero data retention (ZDR), with restrictions for Covered Models. Without a message thread, they add no storage of their own: the API reads a call's state from the conversation. A message thread isn't ZDR eligible. On one, the thread's own retention applies to the whole conversation, and that includes calls that are still running, such as the diagnostic.